Permission policy `auto` in Claude Managed Agents, supported from Go SDK 1.72.0, means that a tool call can pause until the application approves or refuses it. The event loop, which is the code that reads the session's event stream, is where that answer comes from, so it has to handle paused calls. Two rules govern the reply. If nobody is watching the run, send `deny`. Replying `allow` to every paused call is never acceptable. In Go the policy is selected with `OfAuto: &anthropic.BetaManagedAgentsAutoPolicyParam{}`.